Tomás, a junior developer at a hospital software vendor, is writing a helper function that removes an access group from the company's Claude Enterprise organization. He has drafted it to take the group's display name, "Pilot testers", and wonders where that name goes in the request.

It doesn't go anywhere, because the group is identified by ID. The Claude API's beta Delete RBAC Group endpoint (RBAC is role-based access control) has a single path parameter, `rbac_group_id`, a string holding the ID of the RBAC Group to delete. Tomás changes his function to accept the ID and place it at the end of the path:

```
DELETE /v1/organizations/rbac_groups/rbac_group_012rppKaSVsmTo6NqRDXQXNF
```

The call works for Claude Enterprise organizations only. It cannot delete a group provisioned by an identity provider (source type `"scim"`) while a directory is connected.